`claude mcp get <name>` is a Claude Code command that shows which scope contains the definition of a Model Context Protocol (MCP) server. The scope is `local` (only you, this project), `project` (everyone who clones the project) or `user` (only you, all projects). Replace `<name>` with the name given to the server when it was added:

```bash
claude mcp get claude-code-docs
```